A freelance e-commerce consultant has taken on a cosmetics client whose store runs on Cafe24 (카페24). Shoppers drop out somewhere between the product page and payment, and he wants to know whether one tool can look over all the places where that might happen.

Automations.app's Cafe24 sales and conversion plugin, titled "카페24 매출·전환율 개선 스킬 - Automations.app" in the Claude marketplace, names its coverage in its listing. According to that listing, the plugin's 10 Korean-language skills check these areas:

- product options and inventory
- order forms and shipping
- Naver Pay (네이버페이)
- coupons
- pop-ups and application forms
- email
- overseas malls
- conversion measurement

The consultant can compare this list with his client's suspected trouble spots. The checkout questions fall under order forms, shipping and Naver Pay, and his question about tracking results falls under conversion measurement.